**Q: `claude plugin validate --strict` fails with `Unknown field` on `icon` and `supportUrl`. Are those not real Claude Code plugin fields?**

They're real. Both belong to the set that Anthropic's directory reads for a plugin's listing: `icon`, `documentationUrl`, `supportUrl`, `privacyPolicyUrl`, and `termsOfServiceUrl`. Two things can cause your result.

First, check where you put them. They go only in the plugin manifest, `plugin.json`. If they're in a marketplace entry, `claude plugin validate` reports each one as an unknown field.

Second, check your Claude Code version. From v2.1.281 onward, the validator doesn't flag these fields as unknown in `plugin.json`. Older versions print one `Unknown field` warning per field, and that makes a `--strict` run fail. Keep the fields in `plugin.json` and validate with v2.1.281 or later.